**Yes, continue** and **No, cancel** are the choices Claude Code offers to confirm an in-app Entra ID sign-in with the `device-code` flow, where the developer enters a code on Microsoft's page. **Yes, continue** is right only if the account shown is the developer's own or, where no account is shown, only if the developer entered the code themselves. Otherwise the choice is **No, cancel**, which is preselected, so Enter alone cancels. In `claude auth login --organization-gateway`, typing `y` and pressing Enter continues, and Enter alone cancels. Nothing is saved before the developer confirms.